**The `anthropic:unknown` labels under `claude_apps` tags**

`anthropic:unknown:<id>` and `anthropic:unknown` are labels that appear in the `group.tags` field of the Claude API's beta endpoint `GET /v1/organizations/analytics/usage`, under the `claude_apps` namespace. They stand in for a value that isn't one of the tag key's values. The first form includes the value's ID in place of `<id>`; the second is used when the value has no ID. Both labels can be used as filters. `group.tags` is populated only when a tag is in `group_by[]`, and the endpoint is unavailable to organizations with HIPAA readiness enabled.